**Who AI Fluency for Scientists is for**

AI Fluency for Scientists, a beta course on Claude Academy, is aimed at working scientists in the life sciences, whether their work is bench, computational or clinical. It assumes no prior experience with AI. Lessons are short, running 2 to 7 minutes each, and the majority of them are hands-on exercises that the learner carries out in Claude.